While checking costs for a fiction-editing assistant, a developer notices something odd. A refused request was retried on another model with the refusal's token, the retry went through, and the cache was still billed as a write.

With fallback credit on the Claude API (beta header `fallback-credit-2026-07-01`), a successful retry doesn't prove that the credit applied. The field to read is `usage.fallback_credit.status`.

A status of `not_applied` comes with a `reason` that names the check that failed. After fixing that problem, the developer can often still redeem the token with a corrected retry within 5 minutes.

A status of `redeemed` means the credit was applied, but it covers only the part that the first model read from its cache. Anything outside that part isn't credited, which can explain the write charge that remains.